Customers of a moving company describe their furniture in a text box, and the quoting tool asks `claude-sonnet-5-6` for counts. The developer declared `inventory` as a bare object, hoping Claude would name the fields. The request succeeds, and `inventory` is always `{}`.

Structured outputs require `additionalProperties` to be `false`, so Claude can return only keys that the schema lists. The Claude API accepts an object with empty or missing `properties`, but `{}` is then the sole possible value. Every key belongs in `properties`, or in a field of the class or schema passed to the SDK:

```json
{
  "type": "object",
  "properties": {
    "sofas": { "type": "integer" },
    "beds": { "type": "integer" },
    "boxes": { "type": "integer" }
  },
  "required": ["sofas", "beds", "boxes"],
  "additionalProperties": false
}
```

For furniture types that can't be listed ahead of time, an array of items with a `key` and a `value` replaces the object.